**I assumed a Claude model has one ID everywhere, so I copied `claude-fable-5-1` into my Amazon Bedrock config. Is that right?**

For Amazon Bedrock it isn't, because Bedrock uses prefixed IDs for Claude Fable 5.1:

- Amazon Bedrock: `anthropic.claude-fable-5-1`
- Amazon Bedrock (bedrock-runtime): `global.anthropic.claude-fable-5-1`

The plain `claude-fable-5-1` is correct on the other platforms that offer the model. Those are the Claude API, Microsoft Foundry, Claude Platform on AWS, and Claude Models on Google Cloud in both its Google managed and Anthropic managed forms. Claude Platform on AWS is listed separately from Amazon Bedrock and takes the unprefixed ID, so being on AWS does not by itself tell you which string to use. Check which of these offerings your code calls.